A product manager at a scheduling startup messages her company's lawyer late in the afternoon: can the team switch on a small change tomorrow? The lawyer wants to answer in the same chat, quickly, and wonders how seriously to treat such a casual reply.

The `is-this-a-problem` skill addresses this. It belongs to the product-legal plugin in Anthropic's `claude-for-legal` GitHub repository, and it sorts quick legal questions into a fine, needs-a-look or hold call. Its output format treats Slack as the common case, so the reply is shaped for a chat message rather than a memo.

The skill also takes a position on what that message is: "Slack triage replies are internal legal advice." A short, informal reply keeps that status. For that reason the skill has Claude add a work-product header when the reply is being pasted somewhere broadly shared with non-legal people.